The error `This organization doesn't allow signing in without an API key` can appear when you attempt an admin sign-in with the `ant` CLI for Claude Platform:

```bash
ant auth login --profile admin --admin
```

That command asks for `org:admin` on top of the usual sign-in scopes. The workaround has a limit: the resulting token is good for managing the organization and cannot be used to call Claude. To apply it, rerun the sign-in commands with `--scope "org:admin"` where `--admin` was.